`scan_unavailable` is a `content_scan` reason in the Claude Plugins API (hyphenated under the `ce-plugins-2026-09-01` beta). Either the scan could not run, or results are unavailable for now, in which case every scanned version in the response shows it, even one whose scan is `completed`. To tell which:

1. Read the version again after a few minutes.
2. If unchanged, list the plugin's versions. At either step, act on a changed result.
3. If another scanned version there does not read `scan_unavailable`, this scan could not run. Get a new scan.
4. Otherwise, do not upload; return to step 1.